The observation template for a science lesson in the `k12-lesson-plan-creation` skill (Anthropic's anthropics/k12-teacher-skills repository) lists look-fors, each of which names a specific student behavior to watch. The skill has every look-for prefixed with its dimension, meaning Science and Engineering Practice, Disciplinary Core Idea or Crosscutting Concept. The prefix lets the teacher see which dimension they are watching for.